**Q: Should I worry about correctness when Claude Fable 5.1 regenerates a full config file instead of editing one setting?**

Cost is the bigger concern. Claude Fable 5.1 is more likely than Claude Fable 5 to rewrite an entire text file where a targeted edit would do, but the resulting file is usually the same either way. What you lose is output tokens and time.

There are two exceptions to that penalty: the file is short, or most of its content is changing anyway. For small changes in longer files, an instruction appended to the system prompt or first user message that asks for surgical edits brings Claude Fable 5.1 in line with Claude Fable 5 on small and medium changes.